In Anthropic's Claude for Manufacturing plugin, the breakdown-diagnosis skill leaves two decisions with people. Its preventive maintenance (PM) adjustment is a draft for the planner, who owns that schedule. Its diagnosis remains advisory until a technician confirms it. The downtime record that the skill emits carries this state explicitly, so that the production report cannot present an unconfirmed cause as though it were established.